# Reference card: where Claude structured outputs run

Structured outputs apply standard JSON Schema, with some limitations, to what Claude returns. The feature has two forms: JSON outputs, and strict tool use, which a tool turns on with `strict: true`. Both go through one grammar pipeline and share one set of schema limitations.

## Supported models by family

| Family | Model IDs |
|---|---|
| Fable | `claude-fable-5-2`, `claude-fable-5-1`, `claude-fable-5` |
| Mythos | `claude-mythos-5-2`, `claude-mythos-5-1`, `claude-mythos-5`, `claude-mythos-preview` |
| Opus | `claude-opus-5-6`, `claude-opus-5-5`, `claude-opus-5`, `claude-opus-4-8`, `claude-opus-4-7`, `claude-opus-4-6`, `claude-opus-4-5-20251101` |
| Sonnet | `claude-sonnet-5-6`, `claude-sonnet-5-5`, `claude-sonnet-5`, `claude-sonnet-4-6` |
| Haiku | `claude-haiku-5-5`, `claude-haiku-4-5-20251001` |

Appearing in this table does not mean that every model follows identical rules. Some rules and limits differ on Claude 5.5 and earlier models.

## Platform status

The status is stable on each of these platforms:

* Claude API
* Amazon Bedrock
* Amazon Bedrock (bedrock-runtime)
* Claude Platform on AWS
* Claude Models on Google Cloud (Anthropic managed)
* Claude Models on Google Cloud (Google managed)
* Microsoft Foundry

## Data retention

Eligibility for zero data retention (ZDR) is qualified, and restrictions apply to Covered Models. Your prompts are not stored, and neither are Claude's outputs. The one item that is cached is the JSON schema, which is kept for up to 24 hours since its last use. Because strict tool use relies on the same grammar pipeline, these terms cover tools marked `strict: true` as well as JSON outputs.